Graham manages market data subscriptions at a mid-sized fund. Analysts keep copying figures out of FactSet and PitchBook into Cowork by hand, and they ask him whether Claude can reach those services itself.

The financial analysis core plugin, from Anthropic's financial services set for Cowork, includes MCP connectors, which link Cowork to third-party financial data providers. The providers include Daloopa, Morningstar, S&P Global, FactSet, Moody's, MT Newswires, Aiera, LSEG, PitchBook, Chronograph, and Egnyte, so both services his analysts use are on the list. They get the connectors by installing financial analysis from the marketplace at `https://github.com/anthropics/financial-services`. Installing the plugin may not be enough, because access to a connector may require a separate subscription or API key from the respective provider. Graham should contact FactSet and PitchBook for details.